Two models are named in the Claude Opus 5.6 and Sonnet 5.6 System Card, and the document gives detailed documentation of both. Anthropic publishes it at https://www.anthropic.com/document/claude-opus-5-6-sonnet-5-6-system-card. This pairing of Claude Opus 5.6 with Claude Sonnet 5.6 differs from versions 4.5, 4.6, 5 and 5.5, where the Opus model and the Sonnet model each have a separate system card.